An API trigger on a Claude Code routine lets the routine (a saved prompt, repositories, and connectors in Claude Code on the web) be started over HTTP through the experimental routine fire endpoint. When the trigger is added, the Claude Code web UI supplies the complete fire URL next to the bearer token. For that reason, most integrations keep both values as secrets and call the endpoint directly.